**Q: Is there a concrete example of stalled work that Bubble finished with Claude Code?**

A: There is. The Notes panel and the style variables subtab in the Bubble editor had been sitting on the backlog, the team's list of pending work, because the migration effort they needed wasn't justified. Engineers at Bubble, the no-code app development platform, used Claude Code, Anthropic's coding tool, to move the frontend from jQuery to SolidJS and to implement new designs. According to Bubble's Claude case study, that lowered the bar enough that the team actually shipped the work. The case study lists the jQuery-to-SolidJS migration among backlog items previously not worth the effort.